The same share reached through a mapped drive letter, a DFS namespace or another server name counts as a different location to the Claude Office add-in, so each spelling must be listed. A prefix lacking a trailing separator overreaches: `//fileserver/restricted` catches `//fileserver/restricted-archive/` too. SharePoint and OneDrive report percent-encoded URLs, so a space is written `%20`, and non-ASCII characters need an exact match. The add-in only case-folds ASCII letters, treats `\` and `/` alike in Windows paths, and reads a `file:` URL as its path. These rules govern `file_path` identifiers in `access_policies`, which test the open document.